Step 9 of the competitive-analysis skill in Anthropic's anthropics/financial-services repository is synthesis, and it includes a moat assessment that rates each competitor Strong, Moderate or Weak on four moats. Network effects are judged on user/supplier flywheel strength and whether they are cross-side or same-side. Switching costs cover technical integration depth, contractual lock-in and behavioral habits. Scale economies cover unit cost advantages at volume and minimum efficient scale. Intangible assets cover brand, proprietary data, regulatory licenses and patents.